**I saw a deprecation warning on `inferenceGatewayOidc`. Is Claude Desktop about to stop reading it? Do I need to rip it out this week?**

No. In Claude Desktop on 3P (third-party deployments), `inferenceGatewayOidc` is deprecated, but the key will keep working and no end date has been set for it.

The replacement is `inferenceIdpOidc`, used together with `inferenceCredentialKind: "external-idp"`. Timing matters more than speed here: switch once every desktop in your fleet is on a release that reads those newer settings. The `inferenceIdpOidc` key exists since version 2.7032.0, while `inferenceGatewayOidc` goes back to 1.6889.0. If some machines still run a release that can't read the new settings, leave `inferenceGatewayOidc` in place until they are updated.